A recruiter keeps candidates in a Notion database and wants every row whose notes mention "remote", along with rows whose email address ends in a university's domain.

Text matching of this kind is covered in the Notion API reference of the notion-api skill in Anthropic's claude-tag-plugins repository. Properties of type `title` and `rich_text` support the same eight filter conditions: `equals`, `does_not_equal`, `contains`, `does_not_contain`, `starts_with`, `ends_with`, `is_empty` and `is_not_empty`. The `url`, `email` and `phone_number` types use text conditions as well.

For the notes, a `rich_text` property, she uses `contains`. For the `email` property she uses `ends_with`, and `is_empty` would find candidates with no address recorded. Filters are keyed by property name and type, and they go in the `filter` field of the body sent to `POST /data_sources/{id}/query`.